`s3BucketOwner` holds the ID of the AWS account that owns the bucket used for Enterprise Frontier Safeguards (EFS) on Amazon Bedrock. It sits beside the KMS key's ARN and the bucket's ARN in `--storage-configuration`. A platform, the company serving Claude to its own end customers, saves these three values on every end customer's project and not on its account:

```bash
aws bedrock put-project-data-retention-storage \
  --project-identifier "$PROJECT_ID" \
  --model-provider anthropic \
  --storage-destination customer_managed \
  --storage-configuration "kmsKeyArn=arn:aws:kms:us-east-1:111122223333:key/1234abcd-12ab-34cd-56ef-1234567890ab,s3BucketArn=arn:aws:s3:::amzn-s3-demo-bucket,s3BucketOwner=111122223333" \
  --region us-east-1
```